Access changes at the workspace level count as sensitive actions in the Admin API, just as organization-level ones do, and a Claude Console organization should authenticate them with an `org:admin` access token. All the paths follow `/v1/organizations`. Adding someone to a workspace is `POST /workspaces/{workspace_id}/members`. Altering that person's workspace role is `POST /workspaces/{workspace_id}/members/{user_id}`, and dropping them from the workspace is `DELETE /workspaces/{workspace_id}/members/{user_id}`.